Exit tickets are sorted into three stacks on a high school government teacher's desk, and tomorrow's class is unplanned. He also owes his mentor an explanation of why the lesson was tiered as it was.

The closing sections of the social studies teacher plan in Anthropic's `k12-lesson-differentiation` skill serve both needs. "Why this works (1)" and "Why this works (2)" each give one specific tier design choice and the reasoning behind it.

Next Steps then routes each stack. Students marked "Got it", whose exit ticket passes, connect to a forward standard or an upcoming lesson. "Almost there" students get a targeted small-group or conferring move aimed at a specific gap. "Needs re-teaching" students get a specific reteach strategy, or a Tier 2/3 flag if the gap is persistent. The flag is conditional on persistence, so a reteach strategy is the other route for that group.